**Q: I spotted `none` as an option for `safeguards_storage` on a Workspace in the Anthropic Python SDK. What does it stand for, and when did it appear?**

The value `none` is for zero data retention. It was added to a Workspace's `safeguards_storage` field in version 2.23.0 of the Anthropic Python SDK, released on 2026-12-18.

If your code reads Workspaces and branches on `safeguards_storage`, count `none` among the values that it handles, since 2.23.0 made it a value of that field. Read it as the zero data retention setting for the Workspace, not as a sign that the field is missing.